**The Brightflag plugin for Claude has just one invoice tool, a search, correct?**

No. Brightflag's plugin in the Claude marketplace lists four tools with invoices in their names, and only one of them is a search:

- `get_invoice`
- `get_invoice_review`
- `get_invoice_workflow`
- `search_invoices`

Three begin with `get_`, and their names refer to an invoice, an invoice review and an invoice workflow. The fourth, `search_invoices`, is the search you had in mind. All four belong to the plugin that connects Claude to Brightflag, the Enterprise Legal Management platform, so that users can interact with matter, vendor and spend data within Claude.